**Case study: an A/B test on temperature that survives the move to `anthropic` Python SDK 1.x**

A team compares temperature settings for product descriptions written by Claude Sonnet 4.6. Some requests are live calls, and the rest go through `messages.batches.create()`. The experiment has to continue after the SDK upgrade from 0.x.

Three conditions must all hold before a sampling setting is kept. The code must send API version `2023-06-01`, the pinned model must accept the parameter, and the code must visibly depend on it. Here the project stays on `2023-06-01`, and an A/B test on temperature is a visible dependence. Sonnet 4.6 belongs to the accepting Claude 4.6 / 4.5 line, along with Opus 4.6, Haiku 4.5 and, until its retirement on 2027-01-22, Opus 4.5. Older models still served by Amazon Bedrock and Google Cloud Vertex AI accept the parameters too, on retirement schedules those platforms set.

For live calls, the value moves into `extra_body`, whose contents are merged unchanged into the request JSON:

```python
client.messages.create(..., model="claude-sonnet-4-6", extra_body={"temperature": 0.2})
```

For batch requests, `"temperature"` stays in each request's `params` dict. The key is gone from that TypedDict, so a type checker reports it, but the SDK forwards it at runtime.

Two later changes would end the experiment. Claude Sonnet 5, Sonnet 5.5, Sonnet 5.6 and Haiku 5.5 reject non-default values of `temperature`, `top_p` and `top_k`, so switching to one of them leaves nothing to vary. Adopting API version `2026-10-21` has the same effect even on Sonnet 4.6: that version rejects all three parameters on every model, while `2023-06-01` leaves the matter to the model.